**We just moved a workspace to Enterprise Frontier Safeguards. A colleague says I still have to opt out of human review by Anthropic separately. True?**

Your colleague is mistaken. With Enterprise Frontier Safeguards (EFS, in beta), Anthropic Human Review is always off, so there's no separate opt-out to perform. Anthropic Human Review, often shortened to Human Review, is the arrangement in which a small, specialized team at Anthropic can review what automated safety monitoring finds. It matters for workspaces on Anthropic-managed storage, where it can be on. Under EFS, automated safety monitoring still checks your traffic, but the people who review its findings belong to your own organization.